**Recovering from a lost connection mid-turn on a thread**

Your connection breaks while streaming a continue request, the request that sends only new messages on a Claude API message thread (beta header `message-threads-2026-08-12`), and `message_stop` never arrives. Resend the same continue request. The SDK thread helper doesn't perform this retry. The drop might have come during generation or after the server saved the response, so the second attempt can fail. In that case, safely start over by sending your exact copy of the whole conversation in a new create request. The errors that call for this are `thread_already_continued` and `thread_continue_in_flight`.